Message Batches API usage is billed at 50 percent of the standard Claude API prices. This API accepts many Messages requests at once and processes them asynchronously, and the discount covers all usage, input tokens and output tokens alike. Batch rates are written per MTok, short for one million tokens. A rate of $5 / MTok therefore charges $5 for every million tokens, so a job that sends 3 million input tokens at that rate pays $15 for its input.